# Agents and Workflows with Claude

Claude Academy's course on Claude with Google Cloud's Vertex AI describes two ways to structure an application around Claude. A **workflow** is a structured sequence of steps that the developer defines in advance. An **agent** has no rigid sequence. The developer gives Claude a goal and a set of tools, and Claude produces a plan for combining those tools to reach the goal.

The two approaches suit different situations. Workflows excel when you know the exact steps needed to complete a task. Agents are the better fit when the path forward isn't clear, because Claude works out the steps itself.

An agent's power comes from Claude's ability to combine simple tools in unexpected ways. A tool that returns the current date and time does little alone, and neither does a tool that adds a duration to a date. Chained together, they can answer a question about which day of the week falls 11 days from now. A small set of tools can therefore serve a diverse range of requests, without a separate sequence written for each one.

Developers are drawn to this flexibility for a practical reason. They can build an agent once, make sure that it works reasonably well, and deploy it to handle a wide variety of tasks. The same course attaches a warning to that appeal: the agent approach has significant drawbacks in both reliability and cost.